The parallelization workflow, which splits a task for Claude into specialized sub-tasks that run simultaneously and are then aggregated, addresses a problem with complex single requests. A simple prompt might work, but it asks Claude to do a lot of analysis without proper guidance. Expanding that prompt with detailed criteria for every option creates a new problem: an enormous prompt that can confuse Claude, because it has to juggle multiple complex analyses at the same time.